The Zoom plugin, a partner-built Claude plugin in Anthropic's knowledge-work-plugins GitHub repository, includes a team-chat skill with an example on scheduled alerts. That example names two common approaches to sending scheduled alerts in Zoom Team Chat. One uses the Team Chat API, where the alert goes out as a user. The other uses the Chatbot API, where the alert goes out as a bot.